# Study notes: running and tracking tasks in Claude Desktop 3P deployments

Two releases in December 2026 changed how tasks are started, limited, cached and tagged in third-party (3P) deployments of Claude Desktop.

**Starting.** Three quick task controls went away in v19.9903.0 (2026-12-10): the Quick task button, "Open as quick task," and its keyboard shortcut. The Cowork page also left Settings. Look under Desktop app for its settings and in Your Claude for Global instructions.

**Limiting.** The setting `inferenceMaxTokensPerWindow` began counting more in that release. All output of each model call made while Claude works was included, and so were subagents' calls. In long tasks, people hit the limit earlier.

**Caching.** Scheduled tasks changed their cache request in v19.28495.1 (2026-12-15), on installs without the Admin Console. They asked the model provider to hold the conversation for five minutes, down from an hour. Writing the shorter cache costs less, though a run that pauses for longer can cost more.

**Tagging.** The `usageTags` setting, in beta, changed in v19.28495.1:

| Option | Effect |
|---|---|
| `chatsAndSessions` | People can tag chats and Code sessions outside projects. |
| `header` | A tag is also sent to the model provider as a request header. |

From the same release, tags worked in SSH and WSL sessions too.